Employees using an internal IT helpdesk bot have two complaints about long troubleshooting sessions. Whenever the history gets condensed, the exact error text they just pasted is reduced to a paraphrase, and the chat stalls until the condensing finishes.

The bot uses the basic loop of on-demand compaction, the Claude API beta (header `compact-2026-09-04`, select models) that replaces earlier messages with a signed summary block. Two variations on that loop address the complaints. Compaction that keeps recent turns leaves the latest turns verbatim. Compaction in the background lets the exchange carry on while Claude writes the summary. The team doesn't have to pick one, because the two can be combined.

If the bot also sends thinking blocks back to the API and adopts either variation, Claude Platform's guidance on compaction and preserved thinking applies too.